**Worked example: rewriting a memory listing job for Claude Managed Agents**

A nightly Python job lists the memories in a Claude Managed Agents memory store. Its original request sorted the results, filtered on part of a name and went several levels deep:

```
GET /v1/memory_stores/{memory_store_id}/memories?order_by=...&order=...&depth=3&path_prefix=proj
anthropic-beta: managed-agents-2026-04-01
```

The `agent-memory-2026-07-22` beta header, added on July 2, 2026, changed how each of those parameters is treated. The rewritten request looks like this:

```
GET /v1/memory_stores/{memory_store_id}/memories?depth=1&path_prefix=projects/
anthropic-beta: agent-memory-2026-07-22
```

1. **Sorting is gone.** `order_by` and `order` are ignored under the new header, and results arrive in a stable order that the server defines.
2. **`depth` drops to `1`.** Only `0`, `1` or leaving it out is accepted. The old `3` returns a `400` error.
3. **`path_prefix` gains a trailing slash.** The value must end with `/`, and it matches whole path segments instead of a substring.
4. **The saved page cursor is discarded.** A cursor issued without the header isn't valid with it, so the first run begins at page one.
5. **One header, not two.** On memory store endpoints the new value replaced `managed-agents-2026-04-01`, and sending both returns a `400` error.

Staying on the old header only delayed the change, because `managed-agents-2026-04-01` was set to adopt the same list behavior on July 22, 2026. Upgrading the Python SDK to 0.116.0 also brought the change, since that version began sending `agent-memory-2026-07-22` on all memory store calls. If the job passes `betas` itself, it swaps the old value for the new one instead of appending.

The job also used to poll to notice changes to the stores themselves. On July 22, 2026, webhooks gained three `memory_store.*` event types, along with four `environment.*` types, which report lifecycle changes without polling.